An engineering director opens a security report on her team's file-sharing service, sees a long ranked list of code paths, and starts to tell her board that each line is a hole to patch.

That reading is wrong for this report. It came from the Early Reachability Audit, stage 2 of the attack-surface-analysis skill in the Claude Security plugin for Claude Code, and in that audit an inventory item is an audit priority, not a vulnerability. No exploitability is claimed for any item, and the severity of individual bugs found along the way is not the point. The audit maps sensitive or complex code reachable before authentication, without victim interaction, or before the protocol state transition that should gate it. Much of that code is used and must stay early-reachable. The ranking tells her team where review effort goes first.